A parcel-locker company routes Claude calls through a PHP middleware that first asks an internal service for a routing tag. When that lookup fails, the developer sometimes sees the original exception and sometimes an `APIConnectionException`, and wonders which to catch.

In the Anthropic PHP SDK, an exception thrown by middleware normally reaches the calling code unchanged. Two types are treated differently. A PSR-18 `ClientExceptionInterface`, the exception interface of the PHP HTTP client standard, is handled as a connection error and surfaces as `APIConnectionException`. An `Anthropic\Core\Exceptions\RetryableException` makes the SDK retry the attempt, and once no retries are left, the SDK throws that same exception unchanged. If a failed lookup deserves another try, the middleware can throw `RetryableException`; any other exception type outside these two cases arrives exactly as thrown.